`error C2027: use of undefined type 'ZOOMVIDEOSDK_NAMESPACE::IZoomVideoSDK'` is caused by a missing include or a missing namespace in code written for the Zoom Video SDK for Windows. The Zoom plugin's Build Errors Guide fixes it by including the interface header and bringing in the SDK namespace in one of two ways:

```cpp
#include "zoom_video_sdk_interface.h"

// Use namespace
using namespace ZOOMVIDEOSDK_NAMESPACE;
// Or
USING_ZOOM_VIDEO_SDK_NAMESPACE
```